**Why a mod's request over the whole conversation can come mostly from cache**

A Claude Code mod can resend an entire conversation to the model and have the Claude API read most of it from the prompt cache, the API's store of the opening part of a request. This works only while the conversation remains cached. The reason is that the request is a repeat of the last one the conversation made, with the mod's prompt added at the end as a user message. The mods API method with this behavior is `$.model.fork`, which a hook calls as `$.model.fork({ prompt })`.